**Q: What are the options for laying out hooks in a Claude Code plugin?**

There are three, according to the component-patterns reference of the plugin-structure skill in the plugin-dev plugin. Hooks are what Claude Code calls when a matching event occurs. The first layout is monolithic configuration, where a single `hooks.json` carries every hook definition. The second is event-based organization, which gives each event type a file of its own. The third is purpose-based organization, where the hook scripts are sorted into groups by what they do, such as security checks or quality checks. The skill pairs monolithic with 5-10 hooks, event-based with 10+ hooks, and purpose-based with plugins that have many hook scripts.